The founder of a coffee subscription business, who writes the shop's code himself, has a short to-do list. Customers need somewhere to pay, they need to be charged again each month, and the code has to cope sensibly when something goes wrong. He plans to take payments through GoCardless and wonders how much of that list Claude could help with. The GoCardless plugin for Claude, found in the Claude marketplace, names four uses that line up with his tasks. It can be used to generate integration code, the code that links his shop to the GoCardless payment API. It can also be used to set up payment pages and to handle recurring billing, which covers his monthly charges. The fourth use is following best practices for error handling and security.